**Renaming an RBAC Group to "Engineering" from the command line**

To give an RBAC Group the name "Engineering", put the group's ID in the URL, pass the API key as a bearer token in the `Authorization` header, and send the new name as JSON:

```bash
curl https://api.anthropic.com/v1/organizations/rbac_groups/$RBAC_GROUP_ID -H 'Content-Type: application/json' -H 'anthropic-version: 2026-10-21' -H "Authorization: Bearer $ANTHROPIC_API_KEY" -d '{"name": "Engineering"}'
```

This curl command calls the Claude API's Update RBAC Group endpoint. The organization must be a Claude Enterprise organization, and the API cannot modify the group if its source type is `"scim"`, which marks groups from an identity provider.